The runner host of a Claude Code self-hosted environment, meaning the machine or container whose runner process executes cloud sessions, needs outbound HTTPS to several destinations. It must reach `api.anthropic.com`. For the install step it must reach `claude.ai` and the download hosts that `claude.ai` redirects to. For the clone it must reach your git host. The host's clock also has to be synchronized to real time, for example with NTP. Self-hosted environments are in public beta on Team and Enterprise plans.